Fixed concurrency is a standing condition of a measured latency search, which weighs many latency changes to a Claude API workload on an eval. Total concurrency is chosen along with the decision rules and stays the same for the whole search. One exception applies: if the lever (the change being tested) is concurrency itself or the number of items per request, the whole job is timed at production's concurrency instead.